**Non-promptable allowances and cloud platforms**

The non-promptable allowances in Enterprise Frontier Safeguards (EFS) are defined for Claude Platform. There, an offering can serve all of its end customers (your own customers) and cover them with one shared user profile, except those who must be eligible. Don't assume that the same terms carry over to a cloud platform, including Claude Platform on AWS. Ask your account team which requirements apply to the non-promptable offering before you create any user profiles.